**Which Claude plan allows processing of protected health information?**

An organization that wants to run protected health information (PHI) through Claude has to be on an Enterprise plan, whether it was purchased self-serve or with sales assistance. HIPAA can't be turned on for a Free, Pro, Max, or Ultra individual plan, and a Team plan has the same limit. The option that Anthropic provides for this purpose is the HIPAA-ready Enterprise offering.